Customer concentration is, according to the S&P Global tear-sheet skill, the single most important signal in the customer analysis of the Corp Dev (corporate development) tear sheet. The test it poses is whether the top 5 customers account for more than 30% of revenue, a question it marks as critical for acquisition risk. If the tools return any data on top customers or revenue concentration, Claude is told to highlight it prominently.